SemVer, short for Semantic Versioning (specification 2.0.0), is the convention that release numbers of the Anthropic Python SDK generally follow. The word "generally" matters, because the `anthropic` package reserves room to publish certain backward-incompatible changes as minor versions. Three kinds qualify: changes that touch only static types while runtime behavior keeps working, changes to internals that are technically public but neither intended nor documented for outside use, and changes not expected to affect the vast majority of users in practice.